**One incident, two chapters of a report**

An analyst named Dana searches a long report written by a cross-discipline group. The Software Engineering section mentions a 2023 incident, and so does the Cybersecurity Analysis section. After the report is split up for search, the engineering passage shows no sign that the same incident comes up elsewhere.

Contextual retrieval suits this case. Each chunk of the report is sent to Claude together with the full report, and Claude writes a short snippet situating the chunk. For the software engineering chunk, Claude might produce something like: "This section is from a larger report about a cross-discipline group. It includes mention of INC-2023-04-011, which is also mentioned in the Cybersecurity Analysis section."

That snippet names the kind of report and the cross-reference. It is joined to the original chunk, and the combined text goes into the vector and BM25 indexes.